**Would naming models myself do better than `"default"`?**

*Some requests to the Claude API stay refused with `"fallbacks": "default"`, and no second model seems to run.*

It's worth trying. With `"default"`, the refusal's category might have no recommended model that you can access, which leaves the response a refusal. If your requested model has permitted fallback models, list them in `fallbacks` in place of the string:

```json
{"fallbacks": [{"model": "<permitted fallback model>"}]}
```

Take the names from `allowed_fallback_models` on `GET /v1/models/{model}`, retrieved with the `server-side-fallback-2026-07-01` beta, and keep the list to three entries or fewer. This won't help with excluded refusal categories, because server-side fallback never retries those.